Ask Analytics, Rystad Energy's connector for Claude, gives Claude access to an analytics library that holds four kinds of material: research reports, market insights, data commentary and forecasts. The subject coverage spans five areas, which are oil and gas, power and renewables, supply chain, energy transition and macro.